`remotes` and `packages` can coexist in one MCP Registry `server.json`. The `remotes` property describes a remote Model Context Protocol (MCP) server reachable at a URL, while `packages` describes a non-remote installation, such as an npm package. When both appear, a single listing supports remote and non-remote installation. The MCP Registry is in preview, so breaking changes or data resets may occur before general availability.

```json
"remotes": [
  { "type": "streamable-http", "url": "https://email.example.com/mcp" }
],
"packages": [
  {
    "registryType": "npm",
    "identifier": "@example/email-integration-mcp",
    "version": "1.0.0",
    "transport": { "type": "stdio" }
  }
]
```